**Extended thinking in Claude Code**

Extended thinking, the reasoning that Claude does while working on a request, is on by default in Claude Code. The normal view hides the reasoning itself. Press Ctrl+O to switch to the verbose transcript and read it, and use `/effort` to dial the depth up or down. It adds latency, which is worth accepting for tricky debugging or architecture decisions.